Fatima has been trying out her traffic filter by running it as root from her own shell, with all her usual variables set. It works there, which says little about how it behaves in service.

Her filter is a request hook, the `request` executable that Claude Code's self-hosted Agent Proxy runs as the proxy's account to block or answer requests. Test it once you have installed and read it, and before the proxy starts with it. As the proxy's account, pipe in a sample request with the two `CLAUDE_AGENT_PROXY_*` variables set, replacing `<hooks folder>` with the folder where you installed the hook:

```sh
printf '%s\r\n' 'GET https://git.example.com:443/ HTTP/1.1' 'Host: git.example.com' '' | env -i PATH=/usr/local/bin:/usr/bin:/bin CLAUDE_AGENT_PROXY_REQUEST_ID=0 CLAUDE_AGENT_PROXY_BODY_TRUNCATED=0 <hooks folder>/request
```

These three variables are the ones in the hook's environment under the proxy.